**`system=SYSTEM_PROMPT` and the rest of the main-loop call**

`system=SYSTEM_PROMPT` never varies during a session of Anthropic's Python orchestration mode example for the Claude API, because turning fan-out on or off is done with mid-conversation system messages (on supporting models and platforms). The request streams through `client.messages.stream` with `max_tokens=64000`, the Workflow and bash tools, and a per-request timeout, and the complete response comes from `get_final_message()`. The model is `claude-opus-5-6`, `EFFORT` is `"xhigh"`, and setting effort at the top level of the request needs no beta header.

```python
with client.messages.stream(
    model=self.model,
    max_tokens=64000,
    system=SYSTEM_PROMPT,  # static for the whole session
    output_config={"effort": EFFORT},
    tools=[WORKFLOW_TOOL, BASH_TOOL],
    messages=self.messages,
    timeout=REQUEST_TIMEOUT_SECONDS,
) as stream:
    response = stream.get_final_message()
```